**My hand-rolled Python accumulator chokes on events from non-tool blocks in Claude's stream. How do I filter properly?**

Key a dictionary by `event.index` and filter at all three stages. With the Anthropic Python SDK, given your `tools` and `messages`:

```python
tool_inputs: dict[int, str] = {}

with client.messages.stream(
    model="claude-opus-5-6", max_tokens=1024, tools=tools, messages=messages
) as stream:
    for event in stream:
        match event.type:
            case "content_block_start" if event.content_block.type == "tool_use":
                tool_inputs[event.index] = ""
            case "content_block_delta" if event.delta.type == "input_json_delta":
                tool_inputs[event.index] += event.delta.partial_json
            case "content_block_stop" if event.index in tool_inputs:
                raw_input = tool_inputs[event.index]
                try:
                    parsed = json.loads(raw_input)
                except json.JSONDecodeError:
                    print(f"Invalid tool input: {raw_input}")
                else:
                    print(f"Tool input: {parsed}")
```

Only `tool_use` blocks get an entry, only `input_json_delta` fragments are appended, and the `event.index in tool_inputs` check skips stop events from other blocks. Catching `json.JSONDecodeError` matters because tools with `eager_input_streaming` enabled stream unvalidated fragments that may not add up to valid JSON.